**Is a tool result handed straight to the next tool, or does Claude see it first?**

*New to tool use on the Claude API. My agent fetches an order list, looks up each order, then totals them. I assumed the data just flows from tool to tool.*

It doesn't with standard tool use. Every call is a round trip: Claude calls a tool, the result lands in Claude's context, Claude reasons about it, and only then does it call the next tool. A chain of lookups pays for that cycle each time, so latency and tokens pile up as the chain grows. Most of that intermediate data, such as the individual order records behind your total, is never needed again. Programmatic tool calling, where Claude composes the calls into a script, addresses this cost.